**Accepting Anthropic's Data Processing Addendum (DPA)**

The Data Processing Addendum (DPA) from Anthropic is accepted together with Anthropic's Commercial Terms of Service. A customer of Anthropic's commercial products, such as Claude for Work or the Claude API, who accepts the Commercial Terms also accepts the DPA, since the addendum is automatically part of those terms. People who access Claude via a third-party platform or service provider should note that such use is governed by the terms of service of that third-party platform instead.